Requests that travel over a custom transport, or that take a shape your SDK cannot build, fall outside what the beta tool runner for the Claude API lets you control. The same holds for per-token streaming when the runner of your particular SDK lacks support for it. In each of these situations, own the entire cycle of calling the API, executing tools and returning results by writing a manual agentic loop.